AES's multi-agent audit framework, in which several AI agents share the work of a safety audit, relied on two qualities of Claude, according to Anthropic's case study on the energy company. Claude's ability to follow instructions precisely was essential for the framework. Its support for higher API call volumes enabled better synchronization of AES's agent system, which runs with Claude on Google Cloud.